# Checking the compiler version on an old build server

A firm that makes software for weather stations builds everything on a server whose Rust toolchain has not been touched in a long while. The team plans to add plain-language forecasts written by Claude and wants to know whether that machine is ready.

The number to compare against is 1.94.1. The Anthropic Rust SDK, the beta library for calling the Claude API from Rust, needs Rust 1.94.1 or a later release, so an older compiler has to be upgraded before the `anthropic` crate is added.

A second detail matters when copying examples. Anthropic writes the Rust SDK's code samples for the latest stable Rust version, which is a separate thing from the minimum. A team that stays on 1.94.1 meets the requirement, while a team on current stable matches the version that the samples target.